Revoking a leaked connect token disconnects every cluster or host of a Claude Enterprise MCP tunnel that was using it, and each one stays disconnected until it gets a new token. Restoring service takes two people. Deployment belongs to the engineer who runs the tunnel stack. Creation belongs to an Owner, who makes a separate token per affected cluster or host and hands it over by way of the organization's secrets manager. The place to create them is **Connect tokens** on the tunnel's page in claude.ai.